Ten minutes before a client call, Priya, a marketing coordinator, uploads a brand-voice skill that an agency sent her. She wonders whether her company's security check will hold it up until tomorrow. Her teammate Dan adds the identical file that afternoon and gets an answer right away, which makes him suspect the check was skipped.

Both are seeing normal behavior from skill and plugin scanning, the malicious-content check for third-party skills and plugins on Claude Enterprise plans. The scan runs in the background, and most finish in roughly one to two minutes, so Priya's wait is likely short. Dan's quick result comes from caching: scan results are stored, and when the same skill is uploaded again, the result comes back almost instantly.